The Contact Signals Interpretation Guide is a reference file in the contact-research skill of the Common Room plugin, a partner-built plugin in Anthropic's knowledge-work-plugins GitHub repository. Its path is `partner-built/common-room/skills/contact-research/references/contact-signals-guide.md`. The guide sorts contact signals into three types: activity signals, relationship signals, and job/professional signals. It pairs each signal with an interpretation. Two further parts cover Spark persona classification, which assigns contacts to roles, and conversation starters for outreach.